A freelance wedding photographer has a booking in another city in three months, and every evening she reruns the same flight search to see whether the fare has moved. She wants something else to do the checking.

SlickTrip, a plugin listed in the Claude marketplace, is built for this. Its listing describes it in one line: "Search flights, hotels and seats, then get alerted the moment a price drops." It also says that SlickTrip watches travel prices so the user does not have to refresh a search.

The photographer adds the plugin with the listing's Add to Claude button and connects a free SlickTrip account. She then searches for her flight in Claude and sets an alert on the fare. SlickTrip keeps checking it and emails or texts her when the price drops.